A lawyer embedded with an app's product team handles both the team's personal-data work and a steady stream of quick Slack questions before launches. Two Claude for Legal plugins map onto that job.

The `privacy-legal` plugin adds privacy triage that sorts a matter into PIA, DPIA or proceed (a privacy impact assessment, a data protection impact assessment, or going ahead), PIA generation, DPA review as either controller or processor, and DSAR response for data subject access requests. Its policy monitor watches for drift between policy and practice.

The `product-legal` plugin adds launch review against the house risk calibration, a marketing claims check, "Is this a problem?" triage for Slack questions, and feature risk assessment. Each plugin's cold-start interview tailors it to the team, and the results are drafts for the lawyer's own review.